**Q: Experienced with Claude Managed Agents, but unsure here: does an agent's inference geo pin survive a per-session model override, and can I set a different geo that way?**

You can set one, and the pin survives only if you restate it. Inside `agent_with_overrides`, which changes configuration for a single session, an `inference_geo` in the `model` override is applied. It's validated against the workspace's `allowed_inference_geos` when the session is created.

The `model` object is replaced in full, so an override that leaves out `inference_geo` clears the agent's pin for that session. The session then follows the workspace's default inference geo. To change models while staying on the same geo, repeat the agent's `inference_geo` value in the override's `model` object.